# Worked example: changing "30 days" to "60 days" as a tracked change

The docx skill, an example skill in Anthropic's November 19, 2025 article on creating Skills, teaches Claude its "Minimal, Precise Edits" principle with one sentence: "The term is 30 days." The number has to become 60. In a Word file's XML, `<w:r>` is a run of text, `<w:del>` marks a tracked deletion and `<w:ins>` marks a tracked insertion.

**Looking first.** Immediately before writing a script, Claude is told to grep `word/document.xml`. The search confirms the text, shows how it is split across `<w:r>` elements and gives current line numbers, which change after each script run.

**The two attempts.**

```python
# BAD - Replaces entire sentence
'<w:del><w:r><w:delText>The term is 30 days.</w:delText></w:r></w:del><w:ins><w:r><w:t>The term is 60 days.</w:t></w:r></w:ins>'

# GOOD - Only marks what changed, preserves original <w:r> for unchanged text
'<w:r w:rsidR="00AB12CD"><w:t>The term is </w:t></w:r><w:del><w:r><w:delText>30</w:delText></w:r></w:del><w:ins><w:r><w:t>60</w:t></w:r></w:ins><w:r w:rsidR="00AB12CD"><w:t> days.</w:t></w:r>'
```

**Reading the good version.** It has four parts, matching the skill's pattern of [unchanged text] + [deletion] + [insertion] + [unchanged text]. "The term is " stays, "30" is deleted, "60" is inserted and " days." stays. The bad version strikes out the full sentence and inserts it again. According to the skill, repeating unchanged text in that way makes edits harder to review and appears unprofessional.

**The RSID.** Both unchanged runs carry `w:rsidR="00AB12CD"`. That attribute holds the run's RSID, an identifier that the skill wants preserved for text that did not change. Claude keeps it by extracting the `<w:r>` element from the original document and reusing it. For the new tracked changes, the skill's `unpack.py` script suggests an RSID, which Claude notes and uses in the editing script.